**Q: I assumed the Linear option in Claude Tag was an MCP server, or the same Linear connector I added to my own claude.ai account. Which one is it?**

Neither. The Linear connector for Claude Tag calls Linear's HTTP API, with `api.linear.app` preset as its allowed website. It is not an MCP server, and it is not a member's personal claude.ai connector. It is set up by an admin under Organization settings > Claude Tag > Claude's connectors and authenticates with Claude's own Linear API key rather than a person's credential. Pair it with the Linear plugin from Anthropic's plugin marketplace so that Claude knows how to call that API.